**Q: Smallest and largest headcount for Claude Team?**

The Claude Team plan needs at least two members, so a single person cannot buy it for themselves alone. At the upper end, a Team plan supports up to 150 seats. An organization that is already on Team and outgrows that ceiling can upgrade to the Enterprise plan, which is described as migrating the organization from Team to Enterprise. A two-person startup qualifies for Team, a 120-person company fits within it, and a Team organization that grows to need 180 seats would have to move to Enterprise.